Two Claude Code background sessions don't end up sharing a label when you background a conversation whose name is already taken. The session that was listed first keeps its name untouched, and the newcomer gets a number appended, for example `my-session (2)`. If you want a clearer label, highlight the new row in agent view, the research preview screen started by `claude agents`, and use the rename shortcut, `Ctrl+R`.